**Q: I want my Claude Code `Stop` hook to fire only some of the time. What matcher do I give it? I thought every event accepted one.**

Not all of them do. A matcher narrows when a hook fires, but `Stop` is one of ten events with no matcher support. Hooks on these events always fire on every occurrence:

- `UserPromptSubmit`
- `PostToolBatch`
- `Stop`
- `TeammateIdle`
- `TaskCreated`
- `TaskCompleted`
- `WorktreeCreate`
- `WorktreeRemove`
- `CwdChanged`
- `MessageDisplay`

Claude Code passes event data as JSON on your script's stdin, including common fields such as `session_id` and `cwd`. Your script can parse that JSON and act on those fields, which lets it decide for itself whether to do any work on a given run.